A developer at a small tutoring company has embedded live video lessons in a web app. Students report a black box where the tutor should appear, and some hear nothing at all. Before she suspects cameras, microphones or the network, there is a simpler cause to check.

The partner-built Zoom plugin for Claude, kept in Anthropic's knowledge-work-plugins repository on GitHub, includes a session lifecycle reference for the Zoom Video SDK. It says that many "video not showing" and "audio not starting" threads are caused by calling APIs out of order. The claim covers many cases, not all of them.

Her first step is therefore to compare her code with the reference's canonical order: create the client, `init`, `join`, get the stream with `getMediaStream` after joining, start audio/video and render based on events, then leave the session and clean up.